**Can a memory store serve as a real-time message board between agents on self-hosted Claude Managed Agents sandboxes? The idea is that agent A writes a status file and agent B sees it instantly.**

It won't be instant. A memory store (public beta) is a persistent collection of text files, and a self-hosted sandbox does not mount it live. The sandbox holds a synced local copy, which the SDK worker reconciles with the store on an interval. Agent A's status file becomes visible to other sessions only after a sync.

Competing edits are the second risk. When a sandbox's local copy conflicts with the store, the store wins, so agent A's local edit can lose out to what the store holds. Design the handoff to tolerate both the delay and that conflict rule.